**The `command` field and the `node` executable in Claude for Desktop**

The `command` field of a server entry in `claude_desktop_config.json` names the program that Claude for Desktop runs to launch a Model Context Protocol (MCP) server. For a Node-based server the value is typically written as `"command": "node"`, but the field may need the full path to the `node` executable instead. These commands print that path:

```bash
# macOS/Linux
which node
```

```powershell
# Windows
where.exe node
```